**Naming things for our EFS setup now. Is there anything about the bucket name or key I should think of as permanent?**

Yes, three things: the bucket name, the KMS key and the IAM roles. With customer-owned storage for Enterprise Frontier Safeguards (EFS, in beta), once any workspace has used an Amazon S3 bucket, treat all three as tied to your organization.

What matters is use by a workspace. From that point, don't regard the name, key or roles as free-floating resources, even when you later detach the bucket from every workspace and delete its External Storage, which is Anthropic's record of the bucket.